**Question:** Legal placed a hold on a handful of employees. How do I stop Claude Desktop on third-party (3P) from auto-deleting their idle sessions? Our config still says `coworkSessionRetentionDays`.

**Answer:** Change three keys for those users: `chatSessionRetentionDays`, `taskSessionRetentionDays`, and `codeSessionRetentionDays`. Make the edit in whichever source their devices get their configuration from, whether that's a bootstrap server, an MDM profile, the Enterprise Admin Console, or a Claude apps gateway. `coworkSessionRetentionDays` is the earlier name of `taskSessionRetentionDays`, so change the value under that name; if your configuration contains both names, change both values. This only affects automatic deletion of idle sessions. Other deletions continue, such as users deleting their own sessions and Claude Code's own cleanup.